The morning after a tidy-up of her home directory, a data analyst finds that Claude Code can't pick up yesterday's conversation, and pressing the up arrow no longer brings back her earlier prompts. She had removed `~/.claude/projects/` and `~/.claude/history.jsonl`.

Each symptom traces to one of those deletions. The `~/.claude/projects/` directory holds transcripts and auto memory. Removing it loses resume, continue, and rewind for past sessions, plus auto memory for every project, not only the one she meant to clear.

`~/.claude/history.jsonl` records the prompts she typed. Without it, she loses up-arrow prompt recall, `Ctrl+R` history search, and `!` shell-command completion.

When only one project needs to go, `claude purge ~/work/my-repo` (with her own path) deletes that project's transcripts and memory and removes just its lines from the history file.